**I've built plenty of webhook consumers. Am I right that a Zoom webhook event can reach my handler more than once?**

Yes. The Zoom plugin's REST API troubleshooting guide (`common-issues.md`), in Anthropic's knowledge-work-plugins GitHub repository, states: "Webhooks are at-least-once delivery: design idempotent handlers."

At-least-once delivery means that an event may be delivered once or several times, so duplicates are possible. An idempotent handler is one that leaves the same end result whether it processes a given event once or repeatedly. If your handler writes a record when a Zoom event arrives, for example, a second delivery of that same event should not produce a second record.